Shadow mode in Claude Enterprise Inference hooks takes two settings, in this order:

1. Under **Failure handling**, set **Mode** to **Shadow mode**.
2. Turn on **Enforce verdicts**, which starts the flow of prompts to the AI security server, the endpoint that returns allow or deny verdicts.

The settings page confirms the state with a **Shadow mode — not blocking** badge. Returning **Mode** to **Allow the request** or **Block the request** ends shadow mode, and verdicts take effect again once enforcement is on.